**Always-applied keys in Claude Desktop on 3P**

Always-applied keys are the Claude Desktop on 3P (third-party) configuration keys that the app passes directly to the Claude Code process, as environment variables or launch options. They take effect on every Code session. As a rule, neither user-level Claude Code settings nor a separately deployed `managed-settings.json` can override them. Individual keys have exceptions: `skipWebFetchPreflight`, for instance, yields to a separately deployed Claude Code managed-settings file that sets the same key.